A volunteer contributor testing Anthropic's lesson-planning skill watches the step that builds the Word files stop with an error, and he wonders whether the build script itself is broken.

According to the `k12-lesson-plan-creation` skill in anthropics/k12-teacher-skills, the cause is almost always malformed JSON in `lesson.json`, the file that holds the lesson's content and lists its documents. On the skill's Word path, if `render_all.sh` errors, Claude is told to fix `lesson.json` and rerun the same command:

```bash
bash scripts/render_all.sh lesson.json "$OUTPUT_DIR"
```

The repair goes into the data file. Digging into the script is ruled out, since the skill also instructs Claude not to open the renderer scripts in `scripts/`. After a successful run, each document should have its `.docx` and its `.html` in `$OUTPUT_DIR`.